A supply chain planner discovers that the vendor blamed for a defective forging is also the only company qualified to supply it. She had expected the main output to be a request for quotes and asks what deserves attention first.

The claude-for-manufacturing plugin's supplier-caused flag contract addresses this as single-source risk. After checking approval and verifying the part revision, the `supplier-quote-request` skill looks at whether the part has exactly one qualified supplier and whether that supplier is the one implicated. When both conditions hold, the contract says "that is the finding, and it is usually more urgent than the sourcing package itself." Flagging it is the third of four ordered actions the skill takes on receiving the flag from `root-cause-capa`. For the planner's forging, the dependence on one implicated vendor usually comes ahead of the quote paperwork.